Porting a small monitoring job from PHP to C#, a developer at an event-ticketing company copies the field names across unchanged, and they don't match. The job reports how long old keys and buckets must be kept for the company's Claude assistant on Google Cloud's Agent Platform.

These fields belong to the data controls API (beta, called on the Claude API) for Enterprise Frontier Safeguards (EFS, beta), and their spelling depends on the SDK language:

| Field | Java, PHP | C#, Go |
|---|---|---|
| `retired_keys` | `retiredKeys` | `RetiredKeys` |
| `retired_buckets` | `retiredBuckets` | `RetiredBuckets` |
| `expires_at` | `expiresAt` | `ExpiresAt` |

So PHP's `retiredBuckets` becomes `RetiredBuckets` in C#. The meaning stays the same: a key or bucket appears in the retired list only after EFS stops using it for new data, and it must be kept until the listed expiry time.